**Where you can write your own system prompt**

In the guided demo of Anthropic's agent-sdk-workshop repository, the briefing agent's system prompt is locked in `agent.py`, and you configure the agent by flipping three booleans. If you want to write that prompt yourself while keeping the same task and companies, switch to the `00-warmup` breakout. There the prompt is yours to edit directly, through a setting named `SYSTEM_PROMPT`.